**A 45-minute gap before each turn**

Forty-five minutes of idle time ahead of every turn produced a surcharge of 66% to 73% over 1-hour cache pricing in Anthropic's triage measurements on Claude Sonnet 5.5. Shorter idle times were much milder, at 9% to 10% for 20 minutes and 7% for 6 minutes (a figure that leaves out a run with two timed-out refreshes). Each number comes from re-billing a session's own tokens at 1-hour prices. The strategy carrying the surcharge is the 5-minute prompt cache sustained by keep-alive requests.